A team lead evaluating the firm's tools asks whether the running order for a client review will just be copied from what the meeting-recording vendor generates. Under the `/pre-meeting` skill in Anthropic's Claude for Financial Advisors plugin, it will not. The skill has Claude write the prep document's Proposed Agenda section itself, from the data gathered for the household.

Zocks is the skill's example meeting-intelligence tool and one input among several, alongside sources such as the CRM, portfolio data, email and the plan snapshot. The skill tells Claude never to call a Zocks-generated agenda or prep, or Zocks's Default Prompts, a substitute for the Proposed Agenda.